Claude Models on Google Cloud (Google managed) supports vision, Claude's image-input feature, with stable availability and two restrictions. Images must arrive as base64 sources, which embed the encoded picture in the request body. The other two source types, a URL to an online image and a `file_id` from the Files API, cannot be used there. The platform's request size limit is also lower than the one on the Claude API.